**Choosing where a new plugin lands**

A release pipeline that creates a plugin in a Claude Enterprise organization has two options for its destination. It can use the library marketplace, which needs no marketplace ID, or it can name a specific marketplace. The Plugins API finds candidates with the first request below and creates the plugin with the second:

```
GET /v1/organizations/plugin_marketplaces?owner_type=organization&source=manual
POST /v1/organizations/plugins
```

Either way, the first build is the served version, identified by `latest_version_id` in the response. The parameter that names the destination, or is omitted for the library marketplace, is `marketplace_id`.